**Q:** Is there a flag that makes advisor advice readable in Claude Managed Agents? I want to show it in our review UI. The agent runs on `claude-sonnet-5-6` with `claude-opus-5-6` as advisor.

**A:** Readability isn't a flag. In Managed Agents (beta), the advisor is a model the primary thread consults mid-turn, and that model's policy decides what your client sees, mirroring the Messages API advisor tool's result variants. Models that return plaintext there deliver readable text. Models that return redacted results, including Claude Opus 5.6, deliver `[{"type": "redacted"}]` as the message content on every client surface. The agent still reads the full advice server-side.

A plaintext advisor such as `claude-opus-4-8` is valid only when the agent's model is `claude-opus-4-8` or below. Agents on Claude Sonnet 5.5 and later, like yours, pair only with redacted advisors.